`Approve`, in a C# event loop for Claude Managed Agents (beta), is a function that the developer writes. It decides whether a tool call paused with permission "ask" may proceed. Its arguments are the tool's name and its input, an `IReadOnlyDictionary<string, JsonElement>`, and it either asks a person or applies your own rule. If nobody is watching the run it should deny, and it should never allow every paused call.

```csharp
bool Approve(string name, IReadOnlyDictionary<string, JsonElement> input)
{
    return false; // unattended run: deny
}
```